**Questions and answers on the candidate set**

These questions concern Default Attack Surface Reduction, the first stage of the attack-surface-analysis skill in the Claude Security plugin for Claude Code.

*What is the candidate set?*
It is the gap between "reachable by default" and "used by default". The stage has Claude build two inventories, one of entry points and one of what a default install actually uses, and the code that is reachable but unused becomes the set of candidates.

*What counts as an entry point?*
Network listeners and their pre-auth message handlers count, along with entry files, exposed endpoints and any bundled tools.

*How does Claude learn what a default install uses?*
By reading. The stage builds and runs nothing of the target, and it forbids reaching out to the internet for any reason.

*Can a working login mechanism be a candidate?*
Yes, if it is a redundant authentication channel, which the stage defines as an alternate login or credential mechanism that default functionality never exercises.

*Do information leaks belong in the set?*
Two patterns cover them. Enumeration paths are one, especially where several routes lead to the same identity or metadata. Fingerprinting emitters are the other, meaning version strings and metadata that the application volunteers.

*What about tools meant for administrators?*
Administrative and diagnostic conveniences are a listed pattern when they are reachable by default. Debug endpoints and in-application file editors are the examples given.

*Is a candidate the same as a vulnerability?*
No. A candidate is defined by being reachable and unused. The stage is not for bug hunting, and any individual vulnerability found along the way is a byproduct rather than the goal.